**Q: Eval built, baseline recorded on our current Claude model, upgrade not started. What do I run now?**

Run `/claude-api migrate`. That is the claude-api skill's workflow to follow `/claude-api build-eval` when the eval was created for a move to a newer model and the move is still ahead of you, which matches your situation.

The condition matters: this pointer applies to a migration that has not yet been made. Had you built the eval for another reason, such as hill-climbing on the score or reducing spend, a different workflow would come next. One more case: if `/claude-api migrate` is what sent you into eval building in the first place, finish the step of deciding whether to commit the eval and then return to the migration.